Copy and paste caught out a Go developer at a shipping-label automation company. While adding encryption keys for two customers in a row, the developer may have reused the first customer's ID, and attaching the second key now fails with `key_profile_mismatch`.

This error can appear in Enterprise Frontier Safeguards (EFS) on Claude Platform when a platform attaches a customer's key. The value to inspect is the user profile ID on the external key:

| Language | Field |
| --- | --- |
| Default | `user_profile_id` |
| Java | `userProfileId` |
| PHP | `userProfileID` |
| C# and Go | `UserProfileID` |

If that value is wrong or missing, and no workspace uses the key, the developer can delete the external key and add the customer's key again. Both conditions have to hold, so the developer confirms that no workspace uses the key before deleting it.